**Q: If Claude builds my app with the Bubble MCP, do I still need to set up a database, logins and a server somewhere?**

You don't, according to Bubble's listing in the Claude marketplace. The Bubble MCP is the beta connection that lets Claude build apps in your Bubble account, and an app made that way runs on Bubble itself. As a result, there is no separate database, login system or host for you to set up. Bubble says four things come included: user accounts, privacy rules that control who sees what, hosting, and security.